A marina's berth-reservation assistant runs in two places: directly on Claude Platform, and on Claude Models on Google Cloud (Anthropic managed). The developer has been told to put both under the company's own encryption key and files a single permissions request for "whatever admin right lets me do this." The IT desk asks which right, exactly.

There are two answers, because the role for attaching a customer-managed key (CMEK) depends on the platform. A CMEK is a key held in the company's own key management service, which Anthropic uses to encrypt its data. In the Claude Console in general, the person attaching it must be an Organization Admin. On Claude Models on Google Cloud (Anthropic managed), the person needs `roles/claude.admin` instead of Organization Admin, and opens the Claude Console from the Google Cloud console.

The role alone isn't enough; the organization also needs access to customer-managed keys.